**Q: I teach first grade and my sister teaches tenth. We were comparing notes, and I assumed the `k12-lesson-plan-creation` skill ends every ELA lesson with the same kind of written question about the text. Is that right?**

No. The skill's ELA reference (anthropics/k12-teacher-skills on GitHub) sets the format of the exit ticket, the one-item check that ends the lesson, by grade band:

- **K-2 phonics:** word-reading plus word-spelling.
- **K-2 comprehension:** an oral or simple written check.
- **Grades 3-12:** a text-dependent question that requires evidence.

Your sister's lessons have a second option. Grades 6-12 may instead use a self-assessment in which students return to the quick-write from the Launch, the lesson's opening phase.